**I'm fairly new to Claude Code and I keep clicking through the same permission prompts. Can a script answer them for me?**

Yes, that is the job of a `PermissionRequest` hook. A hook is a handler, such as a shell command, that Claude Code runs automatically at a given point in a session. For the `PermissionRequest` event, the handler returns JSON containing `hookSpecificOutput`, and through it the hook allows or denies the permission request on your behalf.

Allowing comes with two extra abilities. The hook can modify the input the tool will receive, and it can apply permission rules so that you aren't prompted again. The verdict itself goes in `decision.behavior`, which takes `allow` or `deny`.